Common area is one of four Zoom Phone outbound calling levels, alongside account, site and user, and it has granular OAuth scopes of its own. Reading its countries and regions or exception rules uses `phone:read:common_area_outbound_calling_rule`. Updating either uses `phone:update:common_area_outbound_calling_rule`. An exception rule is added with `phone:write:common_area_outbound_calling_rule` and deleted with `phone:delete:common_area_outbound_calling_rule`. Every one of these is finished with `:admin` or `:master`, as shown in `granular-scopes.md` from the Zoom plugin for Claude in anthropics/knowledge-work-plugins.